**Allow network egress** is a Claude Team setting found in Organization settings > Capabilities > Code execution. In the unified Claude experience (Chat and Cowork unified), it controls which internet destinations can be reached by code running in the cloud environment, where a chat's longer tasks run. The four choices are off, package managers only, a custom list of domains, or all domains.